The primary owner of a Claude Enterprise organization is the person to ask for an Enterprise Admin API key with the `read:academy` scope, the credential for listing Claude Academy enrollments (members' records in Anthropic's courses). The owner creates the key in claude.ai. It has to be a new key, since the scope can't be added to one that already exists. The key reads only the organization it was created in. Keep it in a secrets manager: anyone holding it can read members' email addresses and course records. Organizations with HIPAA readiness enabled can't use the enrollments endpoint.